**Is there a ready-made way to get Claude Code into a dev container?**

Yes. The GitHub repository anthropics/devcontainer-features contains a Dev Container Feature for it. A Dev Container Feature is a component that you list in the `features` block of a `devcontainer.json` file. This one is named Claude Code CLI, has the id `claude-code`, and lives in the repository under `src/claude-code`. Its job is described in one line: "Installs the Claude Code CLI globally". Once you add it to your configuration, the CLI is installed globally in the dev container. The feature needs Node.js and npm to be available in that container.